**`claude-haiku-5-5`: how cheap, and for what**

`claude-haiku-5-5` charges $0.10 per 1M input tokens and $0.50 per 1M output tokens on the Claude API. Set against `claude-opus-5-6` ($4.00 / $20.00) that is one fortieth of the price, and against `claude-sonnet-5-6` ($2.00 / $10.00) one twentieth. The low rate does not make it a general default. Its place is limited to tasks that are simple and speed-critical, such as classifying text as positive or negative.